When a publishing house reorganised, its HR administrator, Kenji, inherited the cleanup. One new team had to be added in Workable, another needed its entry changed, two overlapping teams were to become one, and an obsolete one had to go. He wondered whether the AI assistant he already used could handle organisational structure as well as applicants.

The Workable plugin on the Claude marketplace connects an AI assistant to Workable by way of the Workable MCP server, and five of the server's listed tools deal with departments:

- `get_departments`
- `create_department`
- `update_department`
- `delete_department`
- `merge_department`

Kenji's tasks match the names closely. `get_departments` fits his first look at what exists, `create_department` the new team, `update_department` the changed entry, `merge_department` the two overlapping teams, and `delete_department` the obsolete one.